**Q: I've stuck with classic Outlook on Windows for years, with the preview area turned off. I installed Claude and can't see it anywhere. What am I missing?**

The preview area, called the Reading Pane, is the first thing to fix. In the View tab, set the Reading Pane to Right or Bottom, because Microsoft states that add-ins are unavailable otherwise.

Next, select a message and look for Claude on the Home tab of the ribbon. If Claude for Outlook is not there, select All Apps on the ribbon and then Claude. With the Simplified Ribbon, All Apps sits behind the ellipsis button. When a message is open in its own window, check that window's ribbon. A newly installed add-in may not appear right away in desktop Outlook, so restart Outlook if the button is still missing.